The value of `path_pattern_count` is a number: how many path patterns a Claude Tag domain entry has after a change. The Activity Feed includes it in the rule events `ccr_agent_proxy_rule_created` and `ccr_agent_proxy_rule_updated`. The patterns themselves are absent, since no rule event holds the text of a path pattern or path prefix; reading the domain entry gives the current text. The Claude Tag API, currently in beta, can be used only by Claude Enterprise organizations.